Chat project activity in the Claude organization Analytics API can be grouped in just two ways: by group with `"rbac_group_id"` or by user with `"user_id"`. Grouping by `"product"` is not among the choices. The type that defines those two dimensions is `AnalyticsProjectGroupBy`, while a project's activity data for a given day is represented by the `AnalyticsProjectActivity` object.